**If I multiply the Claude API token count by the price, I get the total cost of the call, right?**

Not the total. That multiplication gives an estimate of the input side only. The formula takes `input_tokens`, the number returned by `client.messages.countTokens` in the TypeScript SDK, and multiplies it by the model's price per input token. What Claude generates in reply is not part of it.

For `claude-opus-5-6`, priced at $4 per 1M input tokens, it looks like this:

```typescript
const countResponse = await client.messages.countTokens({
  model: "claude-opus-5-6",
  messages: messages,
  system: system,
});
const estimatedInputCost = countResponse.input_tokens * 0.000004;
```

With another model, substitute that model's own input price. Label the result as an estimated input cost wherever you display it.